A C# application can crash on a slow or interrupted Claude API call even though it catches the SDK's catch-all class. If the SDK gives up waiting, the thrown type is .NET's `System.Threading.Tasks.TaskCanceledException`. If the connection breaks while a stream is being read, the thrown type is .NET's `System.IO.IOException`. Neither one is caught by `AnthropicException`, so each needs its own clause, as shown here around a placeholder method, `ReadStreamAsync`.

```csharp
try { await ReadStreamAsync(); }
catch (AnthropicException) { }
catch (System.IO.IOException) { }
catch (System.Threading.Tasks.TaskCanceledException) { }
```